**Q: I just installed my first Claude Code mod and I can't tell whether it's running. Where do I look?**

In a terminal session, run `/plugin` at the Claude Code prompt. Under the tabs there's a dim line that gives the number of mods the session loaded and their names, for example:

```text
1 mod active · first-mod
```

A mod is a plugin whose event handlers run inside Claude Code, and this line is how you confirm that yours loaded in the current terminal session. If you installed or updated the mod from your shell while the session was already open, run `/reload-plugins` in that session to load it, then check the line again.